**When PayPal stays rate-limited: "PayPal unavailable — verify manually"**

An owner about to approve payment reminders needs to know if PayPal payments were never checked. That situation arises after two 429 rate limit errors: one on the 7-day query and another on the immediate retry with a 3-day window, which usually succeeds because its payload is smaller. The PayPal cross-reference is then dropped for the run, scoring uses QuickBooks alone, and each customer in the summary table is marked "PayPal unavailable — verify manually". Anthropic's invoice-chase skill, in the small-business plugin, prescribes this sequence and tells Claude not to drop the caveat silently.